**Q: Does order matter when picking a running Claude Managed Agents session back up in PHP? Catching up on old events before going live feels more logical to me.**

Order matters, and it is the reverse of what you describe. Call `streamStream()` first and `events->list()` second. A stream delivers only events that occur after it opens, so opening it first lets it buffer live events while you read the history.

```php
$streamingClient = new GuzzleHttp\Client(['stream' => true]);
$stream = $client->beta->sessions->events->streamStream(
    $session->id,
    requestOptions: ['transporter' => $streamingClient],
);
// The stream is buffering; now read the history
foreach ($client->beta->sessions->events->list($session->id)->pagingEachItem() as $event) {
    $seenEventIds[$event->id] = true;
}
```

Some events can show up in both the history and the stream. Filter those out by event ID when you iterate over `$stream`.